**Broadcast control workstation in the Zoom plugin's macOS Video SDK scenarios: command channels are mandatory there, correct?**

No, they are optional. The Zoom plugin is a partner-built Claude plugin in the anthropics/knowledge-work-plugins repository, and its broadcast control workstation scenario for macOS centers on a host dashboard. The host uses that dashboard to moderate the session and to control the layout. Command channels are listed as an optional addition, in the words "Optional command channels for runtime operator commands," so their purpose is carrying an operator's commands at runtime. A workstation with only the moderation and layout dashboard still fits the scenario as the plugin describes it.